**Does every Claude Enterprise organization get smart reports, or do some setups rule them out?**

Some setups rule them out. Smart reports, the feature that analyzes how a team uses Claude, can't be used by a Claude Enterprise organization that has any one of these:

- customer-managed encryption keys (CMEK)
- a HIPAA configuration
- a hybrid deployment, where inference runs on the organization's own cloud provider

Zero data retention for Claude Code is treated differently. It doesn't block the feature, but reports then cover only chat and Claude Cowork and skip Claude Code. Eligible organizations still have to turn smart reports on in their settings, since the feature is off by default.